Lucas, a computer science student, kept flipping the left panel of VS Code between his file tree and Claude Code, losing sight of one whenever he opened the other. Claude Code 2.0.56, released December 2, 2025, added VS Code extension support for the editor's secondary sidebar. With it, Claude Code can be displayed in the right sidebar while the file explorer stays on the left, so both are visible together. Two conditions applied. The secondary sidebar support needed VS Code 1.97 or later, and it required setting the sidebar as Preferred Location in the config. Lucas checked his VS Code version first, then set Preferred Location to the sidebar to get the layout with files on the left and Claude Code on the right.